**In review** is the status that the Enterprise Frontier Safeguards (beta) application page shows after a successful submission in Anthropic's Verification Portal. A message saying that your organization isn't eligible yet, shown in its place, means the portal never sent the application, so no decision will come. You may also find no application at all, just a button like **Set up organizations** or **Accept terms**. In that case your company is already eligible and can move on to Finish setup.